A platform engineer named Hana has built a server that talks to her cluster, and she has separately written instructions about running workloads. How, she wonders, should the written instructions refer to the live operations?

The plugin-dev advanced plugin example in Anthropic's claude-plugins-official repository pairs the two. Its sample plugin, enterprise-devops, has a kubernetes MCP server for cluster operations, and the example Kubernetes Operations skill states that it works with that server. The skill shows three calls, which list pods, get pod logs and apply manifests:

```javascript
const pods = await tools.k8s_list_pods({ namespace: 'default' })
const logs = await tools.k8s_get_logs({ pod: 'api-xyz', container: 'app' })
const result = await tools.k8s_apply_manifest({ file: 'deployment.yaml' })
```

`k8s_list_pods` takes a `namespace`, `k8s_get_logs` takes a `pod` and a `container`, and `k8s_apply_manifest` takes a `file`. Hana can document her own server's calls in her skill in the same manner.